**Review notes on a proposed hill-climbing patch**

Context: a team is hill-climbing a Claude-powered support assistant, changing its system prompt round by round against a fixed eval. The analyzer subagent, which reads train-split transcripts, returned this diff:

```diff
-Confirm the order number before discussing an order.
+If the customer says "my blender arrived cracked", offer a replacement.
+Keep greetings to one sentence.
```

**Unrelated hunks.** The patch removes a confirmation rule, adds a damage rule and shortens greetings. A round carries one change: one hypothesis about why cases fail, in one patch, kept or reverted whole. The patch may touch many places as long as they share that hypothesis. Unrelated fixes are bundled only in a breadth pass, which exists for gaps that are each too small to measure alone. Please pick one behavior.

**Memorized content.** The blender sentence is lifted from a train case. Pasting case-specific nouns and phrases like this tends to raise train scores and do nothing on held-out cases. Describe the behavior instead, for example how to respond when any item arrives damaged.

**Deletion with half an argument.** The rationale lists only the cases that should recover once the confirmation rule is gone. A transcript reveals what a prompt block makes the model do. It does not reveal what the block prevents, or what it enables with no visible action. Name the cases you expect to regress as well.

**Missing evidence.** The rationale paraphrases its traces. Quote the relevant lines word for word and give each path in the form `<vN>/traces/<case_id>_rep<k>.json`. This team's `report.html` came from the full viewer, so add `report.html#tab=transcript&ex=<case_id>&cmp=<vN>&rrep=<k>` too, which opens the exact rep in one click.